A tracking ID set through the Zoom Meeting SDK for Web shows up in three places, according to the Meeting SDK Web reference in the partner-built Zoom plugin of Anthropic's knowledge-work-plugins repository: meeting participant reports, dashboard analytics and webhook payloads. The tracking ID is the identifier that an application supplies so that users joining meetings from it can be identified across sessions.